A social media manager wants a video of a presenter talking to camera and reading a short script about a skincare product. She is tempted to use the cheaper model to save money. The QuickDesign skill for the @quickdesign/cli tool tells her not to use Kling 3 Pro for spoken-script UGC, meaning user-generated-content-style clips in which someone delivers lines. It gives two reasons. Kling 3 Pro's text-to-speech is weaker than Seedance's native voice, and Kling 3 Pro offers no `--reference-audio` continuity. The skill's instruction is direct: "For talking-avatar work always start at Seedance R2V." R2V is the reference-to-video mode of Seedance 2.0, which has its own model page in the skill at `./seedance-2.0-r2v.md`. Her presenter video should therefore begin with Seedance 2.0 R2V rather than Kling 3 Pro.